**"Close your personal account" is missing from my Claude settings. What should I check?**

That item in Settings > Account starts a move from a personal Claude account to a Team or Enterprise organization. Work through these checks:

- Confirm you've switched to your organization account.
- Ask your admin whether you have a seat in the organization. Owners need one too.
- Make sure both accounts use the same email address.
- If you subscribed through the Apple App Store, look for "Move to [your organization]" instead.
- If a banner at the top of Claude says "Choose what happens to your personal data," use that instead.

Should it still be missing, your organization's settings may be the reason, so ask your admin.